Calibration testing is the check to run on a Claude contract review Project before it goes live. Take 3-5 non-disclosure agreements (NDAs) that have already been reviewed, put them through the Project, and compare Claude's output with how the firm's associates handled the same documents. Wherever Claude misses nuance or applies the wrong severity level, refine the Project's custom instructions.